**Welcome letter to a new backend developer: how we get response bodies from Claude**

Hello, and welcome to the team.

Your first ticket touches the script that has Claude draft JSON bodies for our endpoints. When Claude's answer has to be formatted as an API response, in our case one with `status`, `data`, `errors` and `metadata`, the Claude Platform feature to reach for is structured outputs. It makes the reply follow a JSON schema that travels with the request.

We work in Python with the Anthropic SDK, so the schema is written as Pydantic classes:

```python
from pydantic import BaseModel

client = Anthropic()


class Payload(BaseModel):
    message: str


class APIError(BaseModel):
    code: str
    detail: str


class Metadata(BaseModel):
    request_id: str


class APIResponse(BaseModel):
    status: str
    data: Payload
    errors: list[APIError] | None = None
    metadata: Metadata


response = client.messages.parse(
    model="claude-opus-5-6",
    max_tokens=1024,
    output_format=APIResponse,
    messages=[
        {
            "role": "user",
            "content": "Write an API response: request req_2abc3def has an invalid email.",
        }
    ],
)

print(response.parsed_output)
```

The routine is short. Create the client, describe the body as a class, hand that class to `client.messages.parse` through `output_format`, and print `response.parsed_output`. Run it once on your first day so that you have seen the whole path.

You mentioned wanting to experiment with Fable and Mythos models in place of `claude-opus-5-6`. Both lines support structured outputs in three versions each, 5, 5-1 and 5-2. The Fable IDs are `claude-fable-5`, `claude-fable-5-1` and `claude-fable-5-2`. The Mythos IDs are `claude-mythos-5`, `claude-mythos-5-1` and `claude-mythos-5-2`, and `claude-mythos-preview` is supported too. The ID goes in the `model` argument.

See you on Monday.